Aiko is debugging why one of Claude Code's helper agents reached a wrong conclusion. Her script archives a transcript whenever a helper finishes, but each saved file turns out to be her main conversation instead of the helper's work.

She is copying the wrong field. The input to a `SubagentStop` hook, which runs when a subagent has finished responding, contains two paths. `transcript_path` is the main session's transcript. `agent_transcript_path` is the subagent's own transcript, stored in a nested `subagents/` folder:

```json
{
  "session_id": "abc123",
  "transcript_path": "~/.claude/projects/.../abc123.jsonl",
  "hook_event_name": "SubagentStop",
  "agent_id": "def456",
  "agent_type": "Explore",
  "agent_transcript_path": "~/.claude/projects/.../abc123/subagents/agent-def456.jsonl"
}
```

Switching the script to `agent_transcript_path` gives Aiko the subagent's record. She can name each archived copy after `agent_id` to keep the files from different subagents apart.